**CMEK: workspace and feature checks by product**

Customer-managed encryption keys (CMEK) with Google Cloud KMS carry a product-specific prerequisite. On Claude Platform, setup needs a workspace that retains data. A new workspace is the ideal choice, because existing data stays under Anthropic's key. The same condition applies to Claude Models on Google Cloud (Anthropic managed). On Claude Enterprise, some features turn off or change with CMEK, and the administrator should know which ones before starting.